**Why not to decode a pagination token when listing organizations**

A string such as `cGFnZV90b2tlbl9leGFtcGxlXzE3MzQ1Njc4OTA=` may invite decoding, but code that depends on its internal structure can break, since the format is subject to change with no notice. The correct handling is to treat it as opaque and hand it back as received. In the Claude API's Compliance API, this string arrives in the `next_page` field of a `GET /v1/compliance/organizations` response and goes back in the `page` query parameter.